# Troubleshooting: a Claude for Government member is missing a newer capability

**Symptom: Claude doesn't draw charts, diagrams, or question forms.**
Check **Inline visualizations** under **Config > Product availability**. The setting arrived in release 2026.12.09.1 and is off by default. If it is on, check the app, since Claude Desktop 18.57950 and earlier versions don't draw them. For charts in Code on macOS and Linux, note that release 2026.12.16.1 brought them under this same setting, starting with Claude Desktop 19.28495.0.

**Symptom: Claude has no tools for SharePoint lists, page publishing, or sharing links.**
Open the **Microsoft 365** card under **Config > Integrations**. Release 2026.12.09.1 added two options there, **SharePoint lists and page publishing** and **Sharing links**, both off by default. Turning them on does nothing for members on Claude Desktop 18.57950 or earlier, which lack these tools.

**Symptom: large chats are slow to send from Claude Code on a weak connection.**
Release 2026.12.16.1 improved this case for Claude Code 2.1.340 or later. Two configurations don't get the improvement: Claude Code set up to use a web proxy, and Claude Code set up to use custom certificates.

**Related: what the service records about installed apps.**
App version matters in all three cases. With release 2026.12.09.1, the Claude for Government service started recording the Claude Desktop version, the operating system, and the installer type that each member runs, and counting them by organization. It also started counting the names of any device settings that the app reports. The values of those settings are not counted.